**Can an admin be invited to a Console or API organization through the Claude API?**

No. Making someone an `admin` is not possible through the API, so an invitation cannot carry that role. A Console or API organization can instead invite a person as `claude_code_user`, `billing`, `developer` or `user`. The chosen value goes in the `role` field of the request body sent to `POST /v1/organizations/invites`, the Create Invite endpoint. These four values apply to Console and API organizations specifically, since Claude Enterprise organizations accept a different set.